**Q: Where does the advisor go in a Claude Messages API call? Which model name goes where?**

The advisor tool, which Anthropic released in beta on April 9, 2026, is declared as an entry in the `tools` array. The request's top-level `model` is the executor, the model that runs the task. The `model` inside the tool entry is the advisor it consults. Anthropic's example uses `claude-sonnet-4-6` as executor and `claude-opus-4-6` as advisor:

```python
response = client.messages.create(
    model="claude-sonnet-4-6",  # executor
    tools=[
        {
            "type": "advisor_20260301",
            "name": "advisor",
            "model": "claude-opus-4-6",
            "max_uses": 3,
        },
        # ... your other tools
    ],
    messages=[...]
)
```

Here `max_uses` caps advisor calls at three for the request. The beta also requires the header `anthropic-beta: advisor-tool-2026-03-01`.